**I'm a new teacher and I don't have time to wade through a huge packet. If Claude differentiates my ELA lesson with the `k12-lesson-differentiation` skill, how long are the documents supposed to be?**

The skill sets page caps. For English language arts lessons, the teacher document, which is the differentiation plan, has a maximum of 3 pages. Each student material has a maximum of 2 pages. The skill, published in Anthropic's anthropics/k12-teacher-skills repository, calls for one teacher-facing plan covering all levels and three student-only materials, one each for the below, at and above tiers. The 2-page limit applies to each of those three student materials separately.